**Subagents in Claude Code**

A subagent in Claude Code is an isolated assistant set up for one specific side task. Each one is a markdown file kept in `.claude/agents/`. The file opens with YAML frontmatter that holds a name and a description, with optional fields for model and tool access. The body that follows the frontmatter becomes the subagent's system prompt.

Loading happens in two stages. When a session starts, Claude Code loads the name, the description and the tool list. The body is handled differently: it does not auto-invoke, and it never enters the parent conversation at all. Claude calls the subagent through the Agent tool and passes it a prompt string. The subagent works in its own fresh context window, and the main session gets back only the final message plus metadata. That message is often the aggregated result of many subtasks.

The pattern extends to large jobs. Subagents can nest up to five levels deep. Dynamic workflows orchestrate tens to hundreds of background agents, and the user does not have to specify each detail of the subagent architecture. The orchestration plan and intermediate results are held in script variables instead of Claude's context window, which Anthropic says enables scale without losing instructional fidelity.

Anthropic's article "Steering Claude Code" (June 18, 2026) named isolation as a main reason to pick a subagent over a skill, which is a folder of instructions that Claude loads into the main session when invoked. It advised a subagent when deep search, log analysis or a dependency audit would clutter the main conversation with intermediate results that won't be referenced again. It advised a skill when the user wants the procedure to play out in the main thread, where each step can be seen and steered.